**Question:** My enum check in the Anthropic C# SDK compares `ToString()` to the wire string and never matches. Why?

**Answer:** `ToString()` on these enums returns JSON, quotes included, so the comparison fails. The SDK's contributor guide (CLAUDE.md in anthropics/anthropic-sdk-csharp) says never to compare through it. Use one of these two patterns, the first against the typed member and the second against the wire string:

```csharp
x.Value() == Enum.Member
x.Raw() == "wire_value"
```

Keep one warning in mind about `Value()`. When the API sends a value the SDK doesn't know, `Value()` is an undefined member, and that member can't be re-serialized.